Ravi built a table of Slack-based Claude usage per employee and hit two puzzles. The IDs do not match his list of claude.ai accounts, and the per-person numbers add up to less than the overall figure.

Both follow from how `group_by[]=claude_tag_user_id` works on the Claude API's beta endpoint `GET /v1/organizations/analytics/usage` (Get Token Usage By Dimension, for `read:analytics` or Admin API keys). The value is the Slack user ID of the member, such as `U0123ABCDEF`, not a claude.ai user ID, so Ravi must match against Slack IDs.

The field is null for usage that is not Claude Tag (Claude in Slack). It is also null for Claude Tag usage not attributed to a single user, for example `monitoring` usage and `proactive` usage that Claude initiated, which explains the shortfall. This dimension cannot be combined with `group_by[]=rbac_group_id` or the `rbac_group_ids[]` filter.